**Is effort fixed for the life of a Claude conversation?**

*Easy questions first, a hard refactor later. I assumed the effort level was one setting for the entire chat. Can it move?*

It can. In the Claude Messages API, a message with `role: "system"` inside the `messages` array may carry `output_config.effort`, which changes the effort level partway through the conversation. This capability is called per-message effort, and it is in beta, even though mid-conversation system messages themselves are stable on supported models such as `claude-opus-5-6`. For your case, append the system message when the refactor begins. If it only sets effort and has empty `content`, it can follow any turn, provided it goes after everything already sent. If it also carries text, it must follow the stricter placement rules for content.